**Worried about setting a call limit on the advisor: will my agent crash halfway through a task once it runs out?**

It keeps working. After the executor model (the one performing the task) reaches the `max_uses` cap on the beta advisor tool in the Messages API, any additional advisor call in that turn comes back as an error inside the tool result:

```json
{
  "type": "advisor_tool_result",
  "tool_use_id": "srvtoolu_abc123",
  "content": {
    "type": "advisor_tool_result_error",
    "error_code": "max_uses_exceeded"
  }
}
```

The executor receives that error and continues without further advice from the advisor model, and the request itself doesn't fail. To see how often the limit is reached, look for `advisor_tool_result_error` with this `error_code` in the response's `content`.